At a translation agency, Jonas keeps a local copy of each agent's details and wants to know when a teammate has changed one on AWS. So far he has been asking in the team chat, and people forget to answer.

The `version` field in Claude Managed Agents on Amazon Bedrock (beta) answers the question. It is a number that starts at 1 and increments when an update changes the agent. In the list of agents, returned by `GET /anthropic/v1/agents`, it is the agent's current version. Jonas stores the number for each agent `id` and compares it on the next run: if a stored 2 has become 3, an update changed that agent.

The same list item means something slightly different in the list of an agent's versions. There each item shows a different version of one agent, so `version` identifies that item's version and is not necessarily the current one.